Putting a connector request block in place and taking it away both use one path, /v1/organizations/connector_request_blocks/{directory_connector_id}: POST for the first, DELETE for the second. A developer who looks for `New` or `Update` on this beta resource in the Anthropic Go SDK will find neither. The writing method on `client.Beta.Organization.ConnectorRequestBlocks` is called `Set`, and the removing method is `Delete`:

```go
client.Beta.Organization.ConnectorRequestBlocks.Set(ctx context.Context, directoryConnectorID string, body anthropic.BetaOrganizationConnectorRequestBlockSetParams) (*anthropic.BetaConnectorRequestBlock, error)
client.Beta.Organization.ConnectorRequestBlocks.Delete(ctx context.Context, directoryConnectorID string, body anthropic.BetaOrganizationConnectorRequestBlockDeleteParams) (*anthropic.BetaDeletedConnectorRequestBlock, error)
```